"Comment" has a specific meaning in the Security posture feature of claude.ai. It names the written answer that is saved along with an attestation, the record of how an organization stands on a security control. The answer responds to a question that the Security posture page can ask while someone attests. Anthropic stores the comment as one of an attestation's two parts, the other being its fields, such as the control and the value.